Late on Thursday, Daniel's refactoring work with Claude halts because his plan's weekly allowance has run out. He wants to save the next allowance for a release, so he doesn't want the refactor resuming while he sleeps.

In Claude Code Projects (public beta), a thread (a session Claude runs for one task) or the project conversation that hits the plan's five-hour or weekly usage limit waits. By default it carries on by itself once the limit resets.

To stop that, Daniel opens **Project settings > General** and turns off **Continue threads automatically when usage limits reset**. He has to do this before the reset. The switch covers the entire project, so he can't hold back only the refactor. With it off, he resumes any thread or the conversation by sending it a message after the reset.